**`Sign in again to continue` card (Claude Desktop, Code tab)**

`Sign in again to continue` is a card the Claude Desktop app shows in the Code tab. It appears when a local, WSL, or SSH session needs a new saved sign-in and you haven't signed in recently. For those session types, seeing it up to about once a month for each account and organization on each computer is routine. That holds with or without single sign-on (SSO).